`/ip-legal:clearance`, the first-pass trademark triage skill in the ip-legal plugin of Anthropic's claude-for-legal repository, tells Claude to prepare a 1-page brief when the user's Role is Non-lawyer. The user brings this brief to an attorney, and it is meant to cut the time that conversation takes. It summarizes the proposed mark, the goods/services and classes, the knockout issues if any were found (intrinsic bars such as a generic or descriptive mark), the similar marks surfaced if any, what was and wasn't searched, and the three questions to ask the attorney.